**claude[bot] as comment author in Claude Code Action**

claude[bot] is the name under which Claude Code Action (`anthropics/claude-code-action`) posts comments when it uses its built-in authentication. If the workflow provides a `github_token`, the action uses that token's authentication instead, and comments appear under a different username. The solution is to remove `github_token` from the workflow file, unless a custom GitHub App is being used.